A content block that shows Claude an uploaded file needs that file's ID, and a Rust program gets the ID at the moment of upload. With the Anthropic Rust SDK, the program builds an `Upload`, sends it through the Files API and keeps the file object that comes back. The ID is read as `file.id` and handed to a constructor such as `DocumentBlockParam::from_file_id(&file.id)`. The call that produces the file object is `client.files().upload(upload).await?`.

```rust
let upload = Upload::from_path("report.pdf").await?.content_type("application/pdf");
let file = client.files().upload(upload).await?;
```